**Do I need to install the Claude API skill separately if I already work in Claude Code?**

No installation is needed there, because Claude Code comes with the Claude API skill bundled. The skill is an open-source Agent Skill published by Anthropic. It provides Claude with up-to-date API reference material, SDK documentation and best practices for eight programming languages.

It is also available for installation from Anthropic's skills repository at https://github.com/anthropics/skills. Keep it distinct from the four pre-built document Skills (`pptx`, `xlsx`, `docx` and `pdf`), which handle PowerPoint, Excel, Word and PDF work and are not available in Claude Code.